**Q: Why would I chart gross negligence instead of ordinary negligence, and what changes in the elements?**

The claim-chart skill in Anthropic's claude-for-legal repository notes that gross negligence or recklessness is often relevant to defeat contractual limitations of liability and to support punitive damages. Its baseline template has four elements: duty of care, an extreme departure from the standard of care, actual and proximate cause, and damages. The ordinary negligence template asks for a breach of duty, while this one asks for an extreme departure from the standard. The template cautions that definitions vary meaningfully by jurisdiction, so the baseline needs to be confirmed against the controlling pattern jury instruction or statute before anything is mapped to it.